# A pairing session on starting slow work with Claude's async tools in Python

Two developers read Anthropic's Python example for async tools, the Messages API feature that lets a slow call run in the background on models that support it.

**Ana:** What in the definition of `run_tests` makes it run in the background?

**Raj:** The definition is ordinary. It has a `name`, a `description` that ends with "A run takes minutes.", and an `input_schema` with a required string `package`. The loop makes it a background call through the way it answers:

```python
executor = futures.ThreadPoolExecutor()

# inside start_tests(tool_use_id, tool_input), after the input check
packages[tool_use_id] = package
running[tool_use_id] = executor.submit(run_tests, package)
return {
    "type": "tool_result",
    "tool_use_id": tool_use_id,
    "content": f"Started the tests of {package}. They are still running.",
    "status": "running",
}
```

**Ana:** And the input check?

**Raj:** It comes first. When `tool_input.get("package")` isn't a string, `start_tests` returns `"content": "Missing input: package"` with `"status": "failed"` and submits nothing.

**Ana:** Does `list_packages` go through the executor too?

**Raj:** No. It's the quick tool, so the loop answers it right away. It takes no input, which is why its schema is `{"type": "object", "properties": {}}`.

**Ana:** The slow tool is a stand-in for a real run. How does it spend its 10 seconds?

**Raj:** It waits on an event, which makes it stoppable:

```python
stop = threading.Event()

# inside run_tests(package)
if stop.wait(timeout=10):
    raise RuntimeError("The test run was stopped.")
```

If nothing sets `stop`, the timeout passes after 10 seconds and the function returns its fixed summary. If the event gets set, the function raises that `RuntimeError` instead.